Automated data collection is what Anthropic's Enterprise AI Transformation Guide recommends, wherever possible, for organizations measuring the impact and adoption of an AI pilot. The guide gives two reasons for it: automation helps ensure that measurements are accurate, and it reduces the burden of manual reporting. In an aside, the guide adds that this collection work is itself "a great use case for AI."